**Two CMEK error codes in the Claude Tag API. Do I need a separate branch in my handler for each?**

One branch can cover the action, since both codes are `400` Bundle errors that refuse the same changes: adding repositories or plugins, and adding or updating credentials or domain entries. The next step is also shared, which is to ask your Anthropic account team what the organization can change.

The codes differ in who receives them:

- `cmek_operation_unsupported` means that the organization uses customer-managed encryption keys (CMEK).
- `cmek_not_ruled_out` is broader. The organization uses CMEK, is approved for it, or has a setup in which Anthropic can't rule it out.

Log which code arrived so that the distinction survives. The Claude Tag API is in beta and is available to Claude Enterprise organizations only.